A retired geology teacher named Oksana writes field notes on her tinydot site in markdown, and she wants to connect the notes to one another with wikilinks and add some embeds. She wonders whether Claude needs a separate tool for each of these jobs.

The Tinydot plugin in the Claude marketplace groups them under one skill, tinydot-content. That skill is meant for work with tinydot sites, pages, markdown content, wikilinks, embeds, frontmatter or site customization. Its trigger is broad: it activates for any tinydot content editing or publishing task. Oksana's wikilinks and embeds both appear on that list, and so would a change to a page's frontmatter. When she moves from editing a note to publishing it, the task still falls under tinydot-content, since publishing tasks activate the skill as well.